The Zite plugin for Claude lists five tools for writing records. Three are named for a single record: `create_record`, `update_record` and `delete_record`. The other two are bulk tools, `bulk_create_records` and `bulk_update_records`. No bulk delete tool appears in the plugin's tool list on the Claude marketplace, so `delete_record` is the only record-deletion tool named there.